Per-tool types such as `BetaManagedAgentsWebFetchToolConfigParams` are the required building blocks for `configs` entries in the Go, Java, C# and PHP SDKs for Claude Managed Agents. In those four languages, `configs`, the override list of `agent_toolset_20260401`, is the union of per-tool types itself. Code written against an SDK where all tools shared one config type must change how it constructs entries. Python, TypeScript and Ruby are unaffected when their dicts and hashes carry just `name`, `enabled` and `permission_policy`.